A product manager for an email and chat archiving service hands a developer a list of sources to support: claude.ai conversations, uploaded documents, project materials and Claude Code sessions. The developer asks whether one set of endpoints covers the whole list.

Most of it fits the Compliance API content endpoints for Claude Enterprise organizations. They expose claude.ai chat content, file uploads, projects and project attachments to compliance reviewers. Their supported uses are eDiscovery (electronic discovery) exports, data loss prevention (DLP) enforcement and account-deletion responses. Reading needs a Compliance Access Key with `read:compliance_user_data`.

The last item on the list is different. Transcripts of sessions in apps such as Cowork and Claude Code are handled by the separate session transcript retrieval, so the connector needs a second integration path for them.